**MCP revisions `2025-11-25` and earlier**

Revisions `2025-11-25` and earlier of the Model Context Protocol (MCP) are the handshake-based protocol revisions. Version `2026-07-28` works differently: every request declares its own protocol version through the `io.modelcontextprotocol/protocolVersion` key in `_meta`. For interoperability with servers and clients that implement the handshake-based revisions, the MCP specification gives its guidance under Backward Compatibility.